Higher-quality file outputs, such as a polished interactive PDF form with fillable fields, can come from letting Claude spend longer thinking through the job. There are two optional ways to allow that extra time. One is to open the model menu and set a higher effort level. The other, which applies only when the chosen model includes the toggle, is to switch on thinking.